**Q: Can I just show Claude how I do a task instead of writing out a skill? I'm on Windows, Enterprise plan.**

That feature exists, but not for your setup. It's called recording a skill: you perform the task while capturing a video of your screen, clicks, typing, and voice, and send it to Claude. Claude then proposes a skill, which you review before saving it.

Recording works only in Cowork in Claude for Mac, on the Pro, Max, Ultra, and Team plans. It isn't available in chat, on Windows, or on the Free and Enterprise plans, so both your operating system and your plan rule it out. Skills themselves are available on Enterprise with code execution enabled, so you can still write one by hand.